**All fingerprints match in `ssh -v -S none` output**

`ssh -v -S none` output lists fingerprints on its `Server host key:` lines, each belonging to the machine named in the next `Host '<name>' is known` line. When you run it because Claude Desktop refused a host key, and every one of those fingerprints matches its machine's own, retry the connection in Desktop. Should Desktop refuse the key once more, the next step is to get Desktop's logs.